Signing in with claude.ai is not enough for Remote Control if Claude Code's requests are pointed at an LLM gateway or proxy instead of `api.anthropic.com`. A custom base URL has blocked Remote Control since v2.1.196, while earlier versions allowed it. The error reads "Remote Control is only available when using Claude via api.anthropic.com.", and the variable responsible in this case is `ANTHROPIC_BASE_URL`.